A contributor or observer who wants a concern to reach the Core Maintainers of the Model Context Protocol (MCP) project has two entry points: posting in `#governance-wg` or bringing it to a monthly working session. Both belong to the MCP Governance Working Group. Items that call for Core Maintainer attention are then carried by that group's Lead to the monthly meeting of Core Maintainers and the leads of Working Groups and Interest Groups. What travels this path is advice only, and it binds no one.